Two volunteers are building a bird-sighting log for a conservation group. One writes the Python service that handles many uploads at once and also a simple one-off cleanup script. The other writes the TypeScript side, prefers Bun, and is unsure an official Claude client runs there.

The Python volunteer needs the `anthropic` package from PyPI, latest version `2.25.0`. Anthropic's Python SDK has both an async client, which suits the upload service, and a sync client, which suits the cleanup script. It also provides Pydantic models.

The TypeScript volunteer needs `@anthropic-ai/sdk` from npm, latest version `1.25.0`. Bun is supported, along with Node.js, Deno and browsers, so the choice of runtime can stay as it is or shift among those four.